The social-content-engine skill in Anthropic's Small Business plugin offers two ways to stage social posts, ranked by preference. The first is HubSpot social staging, which needs HubSpot Marketing Hub Professional or higher and leaves the owner with a scheduled post in the HubSpot campaign queue. The second is a scheduling CSV, used when the owner has no HubSpot account or a non-Professional HubSpot plan; the owner imports that file into Buffer, Later or another tool. On both paths the post is staged and not published.